**Waiting versus asking for a higher gateway cap**

Waiting for a reset does not always solve a spend cap block on a Claude apps gateway. If Claude Code gives no reset date or time, if the block continues once the reset has gone by, or if you reach the cap on a regular basis, the step to take is asking your gateway operator for a higher cap. This advice applies to the gateway's lowercase `spend limit reached` message.